Collections staff at a natural history museum use a cataloging assistant that calls Claude through Claude Models on Google Cloud (Google managed). The director wants Anthropic's approval-only safeguards program, but the developer has no contact at Anthropic and cannot tell whom to ask.

Access to Enterprise Frontier Safeguards (EFS), which is in beta, depends on where Claude runs. On Claude Models on Google Cloud (Google managed), it comes through the company's Anthropic account team. A company without an account team, like this museum, contacts the Anthropic sales team at https://claude.com/contact-sales. Had the assistant run on Amazon Bedrock, the museum would get access through AWS. One exception applies to both platforms: with a Business Associate Agreement (BAA) with Anthropic, EFS is not currently available on either.